**Signatures, please: navigate, screenshot and click in a Claude SDK browser driver.**

All three members of the example driver take a `BetaToolsetCallContext` followed by a typed input object, and each has a different return type. These belong to a subclass of `BetaAbstractBrowserToolset20260801`, in beta in the Python and TypeScript SDKs.

- `navigate` receives `BetaBrowserNavigateInput` and gives back `BetaBrowserNavigateResult`.
- `screenshot` receives `BetaBrowserScreenshotInput` and gives back `BetaScreenshotResult`.
- `left_click` receives `BetaBrowserLeftClickInput` and returns nothing (`None` in Python, `Promise<void>` in TypeScript).

Each of these inputs has a `tab_id`, which the driver forwards to its backend, your own wrapper around a browser automation library. One of them in Python:

```python
def screenshot(
    self, context: BetaToolsetCallContext, input: BetaBrowserScreenshotInput
) -> BetaScreenshotResult:
    data = self.backend.png_base64(input.tab_id)
    return BetaScreenshotResult(data=data, media_type="image/png")
```